A contractor hired to stand up a grant-proposal drafting agent for a nonprofit has been given rights to a single Kubernetes namespace. He is writing back with everything else that he needs before starting.

Installing self-hosted Claude Managed Agents takes cluster-admin rights or the equivalent, since the install creates namespaces, Roles and a ClusterRoleBinding. Beyond a suitable cluster, his list has three more items:

- PostgreSQL 16 or later, reachable from the cluster
- A registry that the cluster can pull from, for images that he builds himself
- A Claude API key, which the server uses for model calls (another inference provider is possible)

His own laptop needs `helm`, `kubectl`, `docker buildx`, `openssl` and the `ant` CLI. Once the release archive is downloaded and extracted, he changes into its top directory and runs every command from there.